**My parser reads `role` on every pending share event and it breaks on revocations. Bug in the API?**

No bug; the two activities have different fields. In the Compliance API feed (`GET /v1/compliance/activities`), `pending_share_revoked` records that a pending share of a project or skill was revoked before the invitee joined the organization. It contains `invitee_email` (the address the share had been created for), `resource_id` (the tagged ID of the resource that was shared) and `resource_type`. There is no `role` field on it. Only `pending_share_created`, written when the share is first made for a non-member's email address, has `role`, which names the role to be granted on joining. Branch on `type` and read `role` only for the creation activity.